**Q: Slightly panicking: Claude Code refused my worktree, and I had uncommitted edits in there. Did it wipe the folder?**

Your folder is still there. When Claude Code declines a directory with an error starting `Refusing to use <path> as an isolation worktree`, it leaves that directory in place on disk, because it may hold work.

Read the rest of the message to see which recovery applies, since not every refusal calls for a new worktree. Some are fixed by launching from the main checkout, changing the worktree path, or repairing the main checkout's git metadata. If the fix is to recreate the worktree, salvage any changes you need from the old directory first, and recreate only after that.